**Scenario: you inherit a Claude summarizer that runs on Vertex AI**

The previous owner has moved on, and you are asked what the service costs and why.

**Where do the numbers come from?** The documentation for Anthropic's Usage and Cost Analytics API does not list Vertex AI traffic, so do not assume its reports include this service. Ask whether the traffic appears in an organization whose reports you can read. If it does not, use logged `usage` objects or the platform's billing view, and profile the workload by reading the request-building code. Code reading is the fallback whenever the reports are out of reach, whether the cause is the platform or a missing credential.

**What does the output side look like?** Note how long the visible summaries run and what value `max_tokens` has. Suppose the requests set neither `thinking` nor `effort`. Look up what this particular model does in that case: if its default runs thinking, those tokens are billed as output, and the summary length alone understates the spend.

**Is anyone waiting?** Trace who consumes each response. If a person watches the screen for every summary, the work is latency-bound. If a nightly job collects them, that portion is a candidate for batch processing.

**Can you use the fix here?** Before proposing a change, confirm that the feature is available on Vertex AI and that the model accepts `effort` at the level you want. Parameter support, defaults and platform availability (Bedrock and Foundry included) change across releases, so check the live Models API or current documentation instead of assuming.